**Fetching weather alerts for a state in the Kotlin MCP tutorial**

To obtain alerts for a given state, the Kotlin weather server from the Model Context Protocol (MCP) tutorial uppercases the state value, appends it to the National Weather Service path `/alerts/active/area/`, and reads the response body into the `AlertsResponse` data class:

```kotlin
val alerts = this.get("/alerts/active/area/${state.uppercase()}").body<AlertsResponse>()
```

Every alert feature in the result is then turned into one formatted string, producing a `List<String>`. This logic lives in a suspend extension function on the Ktor client, `HttpClient.getAlerts(state: String)`.